Every few weeks a paralegal sends the whole office a message asking who might have a record of an engineer's earlier testimony, then waits for attachments to trickle in. Anthropic's case study on Steno describes this pattern. At firms that don't use Steno, transcripts are often stored on attorneys' desktops or Google Drives, so finding one requires an email to colleagues ("Has anyone deposed this expert witness before?"). Someone must then scour several individual transcripts for relevant information, and each might be hundreds of pages long. Steno, which provides court reporting and remote depositions, first addressed the problem by offering firms centralized storage for all of their Steno transcripts. Its founders then went further with generative AI and built Transcript Genius, an analysis platform driven by Claude 3 Opus.